**When Claude runs a helper script from an Agent Skill, do I spend context tokens on the script's source or on what it prints?**

On what it prints. Skills run in a code execution environment with bash, and a utility script can be run through bash without its full contents being loaded into Claude's context. Only the output consumes tokens. For instance, an instruction can tell Claude to run a bounding-box check:

```bash
python scripts/validate_boxes.py fields.json
# Returns: "OK" or lists conflicts
```

The "OK" or the list of conflicts is what reaches the context. This applies when Claude executes the script. A file that Claude reads as reference does consume context tokens, so say in the instructions which of the two you want.